**Out of habit I wrote `for m in client.models.list().data`. Is that the right way to go through every Claude model in Python?**

Drop the `.data`. In the Anthropic Python SDK, `client.models.list()` returns a page object, and the way to go through all models is to iterate that object directly. It auto-paginates, which means the SDK moves on through further pages of Claude Models API results as your loop advances, with no paging code from you.

```python
for m in client.models.list():
    print(m.id, m.max_input_tokens)
```

A list comprehension over `client.models.list()` works the same way, so you can filter the full set of models by capability in one expression, again without `.data`.